EFS terms are accepted by an Organization Admin on the Programs page of the Claude Console, at platform.claude.com/settings/programs, once Anthropic has confirmed that the organization is eligible. If Enterprise Frontier Safeguards doesn't appear on that page, the organization applies for it first. Acceptance is followed by setup, using the EFS setup guide for the organization's platform. These steps get the beta for the organization's own use.